**Plugin path variables on Windows**

Claude Code's plugin path variables, such as `${CLAUDE_PLUGIN_ROOT}` and `${CLAUDE_PLUGIN_DATA}`, mostly expand on Windows to paths with forward slashes, as in `C:/Users/you/...`. Two cases are exceptions. The paths keep their native backslashes in an exec-form hook, and also in a hook that runs through PowerShell. PowerShell is the default shell on Windows when Git Bash isn't installed.